**Q: Go dev here. I found `client.Organization.RateLimits` in the Anthropic SDK, but where do the per-workspace limits live?**

One level deeper: `client.Organization.Workspaces.RateLimits`. C# uses that identical path. The accessor you found covers organization-level limits, while the workspace endpoints of the Rate Limits API, part of the Claude Platform Admin API, sit under the workspaces resource in every SDK:

- Python: `client.organization.workspaces.rate_limits`
- TypeScript: `client.organization.workspaces.rateLimits`
- C# and Go: `client.Organization.Workspaces.RateLimits`
- Java: `client.organization().workspaces().rateLimits()`
- PHP: `$client->organization->workspaces->rateLimits`
- Rust: `client.organization().workspaces().rate_limits()`

These calls are about workspaces, but they still take Admin API credentials. A workspace key, or any other key scoped to a single workspace, doesn't work.